When Claude Code's default responses run longer than you want, the fix is the Concise output style. Replies open with the result or the answer, drop preamble, narration, and recaps, and handle simple questions in one to three sentences. Only the writing gets shorter, since Claude's engineering work stays as thorough as under Default. Detail you ask for and safety-relevant content, such as error reports, are kept complete.